**Worked example: one client tool round trip on the Claude Messages API**

A user asks about the weather in San Francisco. The application offers a client tool, meaning a function that its own code runs, through the request's top-level `tools` parameter. The definition has a `name`, a `description` and an `input_schema` in JSON Schema:

```json
{
  "name": "get_weather",
  "description": "Get the current weather in a given location",
  "input_schema": {
    "type": "object",
    "properties": {
      "location": { "type": "string", "description": "The city and state, e.g. San Francisco, CA" },
      "unit": {
        "type": "string",
        "enum": ["celsius", "fahrenheit"],
        "description": "The unit of temperature, either 'celsius' or 'fahrenheit'"
      }
    },
    "required": ["location"]
  }
}
```

Suppose the tool gets called. The response's `stop_reason` is `tool_use`, and its content holds at least one `tool_use` block:

```json
{
  "role": "assistant",
  "content": [
    {
      "type": "tool_use",
      "id": "toolu_01A09q90qw90lq917835lq9",
      "name": "get_weather",
      "input": { "location": "San Francisco, CA" }
    }
  ]
}
```

Here `id` uniquely identifies this block, `name` says which tool is wanted, and `input` is the object to pass to it. The optional `unit` was left out.

The application reads those three values and runs its own weather function, which returns "15 degrees". It then makes a new request with two more entries in `messages`. First comes an `assistant` message holding the response's `content` exactly as received. Second comes a `user` message carrying the outcome:

```json
{
  "role": "user",
  "content": [
    {
      "type": "tool_result",
      "tool_use_id": "toolu_01A09q90qw90lq917835lq9",
      "content": "15 degrees"
    }
  ]
}
```

The `tool_use_id` repeats the block's `id`, which ties the result to the call it answers. Had there been several `tool_use` blocks, this message would need one `tool_result` for each.